Outbound access was left wide open on a 3D-printing bureau's agent so that its scripts would never hit a blocked connection. The agent repairs model files with shell commands and holds a key for the job queue.

Limited networking in Claude Managed Agents (beta), which restricts an environment to allowed hosts, addresses two risks in this setup. The first is code in the sandbox misusing a credential, such as a script sending the queue key to an outside host. Here limited networking works alongside credentials kept in vaults and approvals for risky actions. The second is data leaving over an open network, as when a `bash` command posts a model file to an outside host. For that risk, pair it with the `web_fetch` domain list. Risk is lowered, not removed, and the key stays usable on any allowed host.